**Q: After removing our Claude Enterprise MCP tunnel from Kubernetes, pods from a setup Job that failed are still hanging around. How do I clear them?**

Delete the failed setup Job together with its related objects. This command selects them by the name `mcp-tunnel-setup`:

```bash
kubectl delete job,sa,role,rolebinding,netpol -n mcp-tunnel \
  --field-selector metadata.name=mcp-tunnel-setup
```

It covers the Job, service account, role, role binding, and network policy with that name. If your install isn't named `mcp-tunnel`, substitute its name in the command.

Under Argo CD, an object can remain even after this. In that case, remove the `argocd.argoproj.io/hook-finalizer` finalizer from the object. One way to do so is `kubectl edit`.